An inspector building a control chart for a bore diameter asks whether she can take the readings from the plant's merged workbook, which already lists inspection results. Under the claude-for-manufacturing plugin's consolidated dataset contract, that workbook is not the authority for a value as recorded, as opposed to a value as normalized.

The contract gives the reasons. The `data-consolidate` skill passes keys through a normalization ladder that rewrites them, and the joined view may have moved a row into a mismatch class, one of eight categories of join failure. A computed control chart needs the measurement the way the gage wrote it. Two skills therefore read the raw quality export for recorded values: `root-cause-capa` and `ncr-writeup`. The dataset still decides which part, work order or lot a measurement belongs to.